Circuit Diagram Maker is a plugin listed in the Claude marketplace that turns a description of a circuit into a drawing. The user says what the circuit contains, and Claude draws the parts, their values and the wires between them using the usual symbols. The output is a file to print. According to its listing, the range runs from a battery with an LED to an Arduino with sensors. The listing also carries a warning: "The drawing is not tested or checked for safety."